Kenji builds mobile apps and has a long list of Claude Code plugins. Finding the one he wants to switch off means scrolling, and a plugin he turned off last week seems to have vanished.

The plugin list on the **Installed** tab of Claude Code's `/plugin` panel has keys for this. In a session he runs `/plugin`, presses **Tab** to reach the tab, and then:

* types to filter the list by name or description
* presses **Space** to enable or disable the selected plugin
* presses **f** to favorite it
* presses **Enter** to open its details

His missing plugin is still installed. Claude Code groups disabled plugins under a collapsed header at the bottom of the list. Favorites are the exception, so a plugin he marks with **f** stays out of that collapsed group when he disables it.